A typo in `inferenceProvider`, the Claude Desktop on 3P key that selects the inference backend, has different effects depending on where the value came from. When a machine-wide MDM (device management) profile delivers the misspelt value, the app still treats it as a request for third-party mode and then shows a configuration error. When the misspelt value sits in the local configuration file, or in Windows policy under `HKCU`, the app reads the key as unset.